Prompt injections are hidden instructions that try to trick Claude into taking unintended actions. For the Claude for PowerPoint add-in, they can arrive in external files such as downloaded templates, vendor files, collaborative documents, and data imports. Testing has identified scenarios where the add-in, if allowed to act without verification, can be manipulated to extract sensitive information, modify critical data, or perform destructive actions.